**Q: I'm new to this and trying to picture it. In Anthropic's riv2025-long-horizon-coding-agent-demo, what does a person actually do to get an app built, and how much of the code do they write?**

People do two things. Someone creates a GitHub issue, and a team admin approves it by adding a rocket (🚀) reaction. From there the agent, which runs in an AWS container, takes over: it clones the repo, writes all the code, commits it and deploys a live preview. The repository's ONBOARDING.md states, "No human writes a single line of the generated app."

The rocket reaction is the approval step between filing an issue and starting a build. The repository was made for the AWS re:Invent 2025 demo and is now archived, with its code kept for reference.